**Stopping Claude from editing files too early**

For a coding assistant that should advise first and leave files alone until asked, a prompt can make Claude 4.6 and later models and Claude Haiku 4.5 less prone to start implementing right away. The prompt tells Claude to hold off on implementation and file changes without a clear instruction. Ambiguous requests should get information, research and recommendations. Edits should follow only an explicit request from the user. Anthropic's sample for this conservative behavior puts the text inside `<do_not_act_before_instructions>` tags.